**Q: My MCP server already asks users to pick one item from a plain list. Did the enum rework in SEP-1330 force me to rewrite that?**

No. Under SEP-1330, the Final MCP proposal created 2025-08-11, a single-select elicitation enum without titles is unchanged. It stays a `string` schema with an `enum` array of plain values:

```json
{
  "type": "string",
  "title": "Color Selection",
  "description": "Choose your favorite color",
  "enum": ["Red", "Green", "Blue"],
  "default": "Green"
}
```

The proposal names this shape `UntitledSingleSelectEnumSchema`, and it suits values that are human readable and fine for display. The top-level `title` labels the schema as a whole, and the individual values have no titles. SEP-1330 is a historical record, with the current MCP specification being authoritative.